**Q: If I share a Claude Data dashboard built on Snowflake, whose connection runs the queries?**

Each viewer's own, as long as live sharing is off. When you share a Claude Data dashboard without live sharing, it loads its data using the connections of the person who is looking at it, and your Snowflake connection isn't the one used for them.

The alternative is live sharing, which is in beta. It lets people in your organization see results that come from your connections, saved results included. Because it runs on your access to the data source, everyone you share the dashboard with sees those results, even people with no access to that source. Check what the dashboard shows before you share it that way.